# Worked example: following one customer's access token in Claude API linked billing

An app uses linked billing (Claude Platform OAuth, beta) to bill a customer, Northwind, for Claude API requests. Northwind's Claude organization is tied to one of the app's user profiles by a record called a connection, and the app holds an access token and a refresh token for it.

**Monday.** The app calls `/v1/messages` with Northwind's access token and sends no `anthropic-user-profile-id` header. Token requests don't need one. Another job authenticates as the app's operator service account, sets `bill_to: "user_profile"` in `billing_policy` with the `user-profiles-billing-2026-10-01` beta header, and omits the profile header too. That job gets 400 `user_profile_required` until it sends Northwind's user profile ID.

**Tuesday.** A developer tries the access token on Message Batches and receives 403 `permission_error` with no error code. That endpoint doesn't take customer tokens, so the call moves to the operator service account.

**Wednesday.** The connection ends. One request with the token returns 403 `user_profile_billing_not_authorized`, the next returns 401 `authentication_error`, and a third returns the 403 again. After a connection ends, each request with its token can get either error, and no order is guaranteed.

**Thursday.** The team decides whether to ask Northwind to link again. A 401 alone doesn't justify it. Linking again is right only if the profile shows as **Unlinked**, the app holds no refresh token, or a refresh returns `invalid_grant`. Northwind's profile shows as **Unlinked**, which meets one condition, so the app sends Northwind through linking again.